**Right after my summarization step runs, the Claude API returns a 400 about a thinking block and "a different conversation", with no clue about which field is wrong. Is the detail hidden somewhere?**

It isn't hidden. "The block is bound to a different conversation" means a thinking block failed preserved thinking's prefix check, so something before the block changed after Claude produced it. The message adds a sentence naming the change only where the API can tell what it was. When that sentence is missing, the comparison falls to you: put the failing request next to the earlier ones and find the difference. Given your timing, check compaction first. A known cause is sending a compaction block while the messages it summarizes are still in the history.